**`--file` takes a plain path, string fields take a quoted `@` path**

`--file` on the upload command of `ant`, the Claude API's CLI, accepts a bare path, as do other flags that take a file path:

```bash
ant files upload --file ./report.pdf
```

A string-valued field in a stdin document or a structured flag value is different. To inline a file's contents there, prefix the path with `@` and wrap it in quotes:

```yaml
system: "@./prompts/researcher.txt"
```